`kubectl patch secret` with `--type merge` adds the SMTP password to `cma-server-keys` for self-hosted Claude Managed Agents on Kubernetes and keeps the Secret's other keys. Run this line alone, type the password and press Enter, which keeps it out of shell history:

```bash
IFS= read -rs SMTP_PASSWORD
```

Then patch the Secret:

```bash
[ -n "$SMTP_PASSWORD" ] && printf '{"data":{"CMA_MAIL__PASSWORD":"%s"}}' "$(printf %s "$SMTP_PASSWORD" | base64 | tr -d '\n')" \
 | kubectl -n cma-server patch secret cma-server-keys --type merge --patch-file /dev/stdin
unset SMTP_PASSWORD
```

Success prints `patched`. Substitute the name in `server.secretName` if it's set, and use the earlier names when the values file has `earlierNames: true`.